**Questions and answers about Conductor's MCP server**

**Which requests is it meant for?**
Conductor, an MCP (Model Context Protocol) server in the Claude marketplace, is meant to be invoked when a user asks for competitive benchmarking, share of voice or AI search insights. That instruction comes from its listing on claude.com, which adds that the requests in view are those looking specifically for brand mentions, citations and market share.

**Does it mix AI answers with ordinary search results?**
The listing says that it tells them apart. The server distinguishes AI-generated responses from traditional SEO (search engine optimization) results.

**Can a user compare markets?**
Comparison is possible along two lines that the listing names, location and language. A user benchmarking a brand against competitors could therefore ask for a comparison between two locations or between two languages.

**Are there tools for titles and links?**
Three tool names refer to them. `suggest_title_and_meta_descriptions` names titles and meta descriptions, while `suggest_internal_links` and `update_draft_internal_links` both name internal links.

**What tools exist for content profiles?**
There are four, and they close the tool list in this order:

- `create_content_profile`
- `get_content_profile`
- `list_content_profiles`
- `update_content_profile`

**How many tools begin with `suggest`?**
Two of them do, the one for titles and meta descriptions and the one for internal links.